**My system prompt tells Claude to stay inside the repo. Does my text editor tool handler still need a path check?**

*Claude API, small coding agent.*

Yes. The text editor tool (`text_editor_20250728`) is client-executed: Claude sends a command with a `path`, and your code touches the disk. That `path` is untrusted model output, so the boundary has to be enforced in the handler. Pick one fixed project root and confine every file operation to it. Before running any command, including a read-only `view`, resolve the supplied path to its canonical form and verify that the result is still within the root. If it falls outside, refuse the request and send back a `tool_result` with the error text and `"is_error": true`.